**Q: I added "please be quick" to my Claude agent's instructions once, at the top. Is that the whole elapsed-time technique?**

That covers half of it. The technique has two parts. One is telling the agent that time matters, which can go in the first `user` message or in the system prompt. The other is showing the agent the elapsed time on every request.

Together they make an agent finish sooner and cost less, at some risk to quality. In Anthropic's measurement, a single Claude Opus 5.5 agent at `medium` effort took 47% less time on the median DRACO research task, and its average score was 4.1 points lower. Check the score on your own tasks before adopting the changes.